A long flight looks like a good time to set up a local agent server, so the author of a screenplay-formatting tool downloads the release archive at the gate and plans to build everything after takeoff, offline.

The build has to happen while she still has a connection. The first start of the Docker Compose stack for self-hosted Claude Managed Agents needs network access, because the first build pulls from three places: Docker Hub, the Alpine package repositories, and GitHub releases. Having the archive isn't enough. From the extracted archive's `compose` directory, with `.env` in place, this command does the build and start:

```bash
docker compose up --build -d
```

On a filtered network, those three sources are the ones to check before the first start. Separately from the build, the server calls the Claude API for model calls, using her Claude API key.